The IP allowlist (beta) controls where a key works and says nothing about how long it works. In a Claude Platform organization, two measures address lifetime: setting a short key expiration, or moving to Workload Identity Federation, which uses short-lived tokens instead of keys. Taking one of these steps is safer than relying on allowlisting alone.